**How later scans decide what to flag**

Deciding which issues are worth flagging depends, in later scans of a project, on a threat model that was produced from the project's own code and that the team has been able to review and edit. The product that generates these threat models and applies them to subsequent scans is Claude Security, in the version Anthropic released on October 21, 2026.